**"Invalid client_id or client_secret" in Zoom Team Chat apps**

"Invalid client_id or client_secret" is an authentication error covered by the Team Chat troubleshooting guide of the Zoom plugin for Claude, part of Anthropic's knowledge-work-plugins repository. The guide traces it to incorrect credentials or to using the wrong environment, meaning development versus production. Its fix has three steps: verify that the credentials in the `.env` file match those in Zoom Marketplace, check that the Development credentials are in use and not the Production ones, and regenerate the Client Secret if needed.